An engineer who runs `ant apply` during a deploy, checks the result with `list` or `retrieve`, retires something with `archive`, or adds `--debug` to investigate is working at a once-per-deploy or ad hoc cadence. Agents and environments fit that rhythm because they are relatively static. Together with skills, vaults and files, they make up what is called the control plane of the Claude API, the territory of the Anthropic CLI (`ant`).